**Members' edits to synced plugins can be lost for good**

Changes that members made to synced plugins and skills on their computers are at risk whenever a Team or Enterprise organization disables plugins and skills for everyone. Re-enabling brings the plugins and skills down again, without those changes. Default-installed and required organization plugins can be removed, and so can plugins that members installed or uploaded to their personal accounts in the organization. Claude Desktop performs the removal, and the trigger is an Owner turning off the plugins and skills switch under Policy in Organization settings.